Omar's rules denying Anthropic's built-in session tools work everywhere except on the machines that send model requests to Amazon Bedrock. He manages runners, the processes that execute cloud sessions in a Claude Code self-hosted environment (public beta, Team and Enterprise plans).

The cause is where the rules live. Deny rules for Claude Code Remote, the MCP server that Anthropic's control plane attaches to cloud sessions, have two possible homes. Server-managed settings reach sessions without any change to the runner. The alternative is `~/.claude/settings.json` on the runner. Server-managed settings don't reach sessions on a runner that sends model requests to Amazon Bedrock or Google Cloud's Agent Platform, nor on one that serves Claude Tag channel sessions. On those runners Omar has to put the `permissions.deny` rules in `~/.claude/settings.json`.